**Tracking new, edited and removed Claude Code onboarding guides**

Creating, editing and deleting a Claude Code team onboarding guide are all logged under one activity type in the Claude Compliance API. The cases are told apart by the required `action` value, which is `"created"` for a new guide, `"updated"` for an edit, `"deleted"` for a removal, or `"unspecified"`. That single type is `claude_code_team_onboarding_guide_updated`, so one filter covers all of them:

```
GET /v1/compliance/activities?activity_types[]=claude_code_team_onboarding_guide_updated
```